# Troubleshooting: a `compaction` block arrives with `content: null`

**Applies to:** threshold compaction (beta, header `compact-2026-01-12`) in the Claude Messages API, on requests that define `tools`. Threshold compaction summarizes older context automatically once input tokens reach a trigger and returns the summary in a `compaction` block.

**Symptom.** The response includes a `compaction` block, but its `content` is `null`, so there is no summary to continue from.

**Likely cause.** Compaction has an internal summarization step. If the request includes `tools`, the model occasionally calls one of them during that step instead of writing the summary. This is a known limitation, and it is intermittent.

**Fix.** Set the compaction `instructions` to a prompt that states outright that no tools may be called. This wording serves as an example:

```text
Summarize the transcript inside <summary></summary> tags. Include relevant information in the summary for continuing the task in the next context window. Do not call any tools while writing this summary; respond with text only.
```

**What does not work.** Routing the summary to a separate model is impossible. The model named in the request also writes the summary, and no option selects another one for that step.

**Exception for threads.** A message thread does not accept `instructions`, so the prompt above cannot be supplied that way in a thread.

**Defensive check.** Code that rewrites its history after a compaction should confirm that a summary exists first. In Python, given a `response` from `client.beta.messages.create`:

```python
compaction_block = next(
    (block for block in response.content if block.type == "compaction"), None
)
has_summary = compaction_block is not None and compaction_block.content is not None
```

When `has_summary` is false, keep the full history.